# Troubleshooting: raw-response code misbehaves after installing `anthropic` 1.x (Python)

These entries cover code that calls `.with_raw_response`, the accessor that returns a response object with headers and body, after the SDK moves from 0.x to 1.x.

**`raw.text` gives a method, not the body, on the sync client.** Sync code is affected by the upgrade too. `.text` became `.text()`, and `.content` was replaced by `.read()`. With an async client the same reads are `await raw.text()` and `await raw.read()`.

**`raw.parse()` gives a coroutine instead of a message.** The client is async, so the object is an `AsyncAPIResponse`. All four body readers on it, `parse()`, `json()`, `text()` and `read()`, must be awaited. The sync client keeps plain `raw.parse()`. Compare the two versions of an async call:

```python
# 0.x
raw = await client.messages.with_raw_response.create(...)
print(raw.headers["request-id"], raw.text)
message = raw.parse()

# 1.x
raw = await client.messages.with_raw_response.create(...)
print(raw.headers["request-id"], await raw.text())
message = await raw.parse()
```

**A bulk edit broke unrelated code.** A project-wide replacement of `.text` with `.text()` reaches objects that never came from a raw-response call. Revert those, and redo the edits only on values traceable to `.with_raw_response.`, including ones passed along by variables, returns or fixtures. Remove any second `await` that the edit stacked on an already awaited read, and restore `.with_streaming_response` code, which needs no change.

**Unsure whether `raw.http_response.json()` must change.** It does not have to. `APIResponse` and `AsyncAPIResponse` now offer `json()`, `iter_bytes()`, `iter_text()` and `iter_lines()` themselves, but the 0.x path through `http_response` remains valid.